When a Claude API call that used to succeed starts returning 400 right after its tools were edited, the edit is a likely suspect. Several parameter mistakes share this status and the `invalid_request_error` type, among them a `max_tokens` value over the model's limit. With `model`, `max_tokens` and `messages` unchanged and valid, the cause to examine next is an invalid tool definition schema.